A user answering a question from a Claude Code slash command is never confined to the listed choices and can always supply custom input. The command's author does not have to add anything for this, because the extra choice appears automatically. It is the "Other" option of the AskUserQuestion tool, as described in the command-development skill of Anthropic's plugin-dev plugin.